**Q: Am I right that the cease-and-desist command in Claude for Legal's IP plugin also works on letters we receive, not only ones we send?**

Yes, that's correct. `/ip-legal:cease-desist`, part of the ip-legal plugin in Anthropic's Claude for Legal repository, works in both directions: it drafts a cease-and-desist (C&D) letter, or it triages one that you received.

DMCA (Digital Millennium Copyright Act) work has its own command, `/ip-legal:takedown`. That command covers three tasks: a DMCA notice, response triage, and a §512(g) counter-notice.

Whatever either command produces is a draft for attorney review. Anthropic says the plugins are built with explicit gates before anything is filed, sent or relied on.